`admission_arm` is an optional, nullable field on the Compliance API activity `claude_insights_report_attribution_viewed`. It states how the member who viewed a Smart Report's attributed rendering (findings tied to identified members) was admitted. The value `"admin"` means an organization admin, `"delegate"` a member allowed to run reports on a limited scope, and `"share_recipient"` a member the report was shared with; `"unspecified"` is the fourth value. Events recorded before the field existed do not set it.

```json
{
  "type": "claude_insights_report_attribution_viewed",
  "report_id": "insr_01HX...",
  "admission_arm": "share_recipient"
}
```